**Design note: adopting the ClaudeForFoundationModels dependency**

*Context.* Our iOS 27 app will call Claude through Apple's Foundation Models framework, using the Claude for Foundation Models Swift package, which lets a `LanguageModelSession` use Claude as its model.

```swift
dependencies: [
  .package(url: "https://github.com/anthropics/ClaudeForFoundationModels.git", from: "0.1.0")
]
```

*License.* The package is released under Apache 2.0, and we will list it that way in our dependency inventory.

*Maturity.* The integration has beta status on every model. On the Claude API it runs through the Messages API, marked beta for all models, so picking a different Claude model does not take us out of beta. APIs might change during this period, and iOS 27 and Xcode 27 are in beta too.

*Getting fixes.* Defects we find go to GitHub issues, where bug reports are welcome. External pull requests are not accepted during the beta period, so our schedule cannot assume that a fix we write will be merged upstream.

*Scope.* The roadmap has two items that the package does not cover. The overnight job that was planned around batch processing cannot go through it, because batch processing is unavailable there. The same holds for the usage estimator that was meant to rely on token counting. Both features appear among those the package leaves out, together with prompt caching controls, stop sequences, the Files API and beta headers. We will handle these two items on our back end, outside the package, and use the package for in-app conversations.